**Q: My Claude Code plugin loads with zero errors, so it's working, right? Nothing else to test?**

Not necessarily. A clean load doesn't show that the plugin steers Claude the way you meant it to. To measure that, write eval cases, which are test cases you author for your plugin, and run them with this command:

```bash
claude plugin eval
```

Run it in your shell. It executes your cases both with the plugin and without it, then scores the difference between the two. That comparison tells you how reliably the plugin guides Claude's behavior, which a successful load can't reveal. The cases come from you as the plugin author, so start by writing an eval suite that covers the behavior you expect the plugin to produce.